Lucía, a graduate student recording remote focus groups, has the C++ files for a bot and the libraries in place. She has never compiled this kind of project and cannot tell where the finished program will end up.

The Zoom Video SDK Linux session-join example in the partner-built Zoom plugin uses CMake, a build-configuration tool, in three commands:

```bash
mkdir build && cd build
cmake ..
make
```

The executable is named `ZoomVideoSDKBot`, after the project name in the example's `CMakeLists.txt`. It does not stay in `build`: that file sets `RUNTIME_OUTPUT_DIRECTORY` to `${CMAKE_SOURCE_DIR}/bin`. Lucía therefore changes into the `bin` directory with `cd ../bin` and runs the bot from there.